**Q: The Claude Academy connector is showing a connection error. How do I tell whether it's their server or my setup?**

Open `https://academy.claude.com/mcp` in a browser. That is the exact endpoint, and a trailing slash is fine. If a short JSON configuration appears, the server is up and the problem is on the client side. In that case, check that the connector is enabled in the chat's tools menu, or run `/mcp` if you are in Claude Code. The network is the other thing to rule out: if yours blocks academy.claude.com, ask your IT team to allow it. The same checks apply when Claude Academy simply isn't responding.